**Q: For the ATAC side of MultiVI, I leave the peak counts untouched and feed in every peak, right?**

No, the MultiVI reference in the scvi-tools skill of Anthropic's bio-research plugin changes both the values and the peak set. It filters peaks with `min_cells=10`, then binarizes accessibility so that any value above zero becomes 1 and the rest become 0, stored as `np.float32`. If more than 50,000 peaks remain, it ranks them by summed accessibility and keeps the top 50,000. The result goes into `layers["counts"]`.

```python
adata_atac = mdata.mod['atac'].copy()

sc.pp.filter_genes(adata_atac, min_cells=10)
adata_atac.X = (adata_atac.X > 0).astype(np.float32)

if adata_atac.n_vars > 50000:
    peak_accessibility = np.array(adata_atac.X.sum(axis=0)).flatten()
    top_peaks = np.argsort(peak_accessibility)[-50000:]
    adata_atac = adata_atac[:, top_peaks].copy()

adata_atac.layers["counts"] = adata_atac.X.copy()
```